"The block is bound to a different conversation" is a 400 error that can show up even when you only ask how many tokens a conversation holds. It signals that a thinking block failed the prefix check: what precedes the block isn't what was there when Claude wrote it. Messages requests to models with preserved thinking can produce it, and on the Claude API so can token counting. Code that counts tokens for a history with thinking blocks should therefore be ready for this error.